**Practice exercises on signing in with Claude, with answers**

These exercises cover signing in with Claude, a beta Claude Platform feature that lets people log in to an application with their Claude account.

**Exercise 1.** Put these events in order: (a) the app receives a signed ID token; (b) Claude's approval page shows the app's name and request; (c) the user picks Claude and signs in; (d) the user approves, and the browser returns to the developer's server.

*Answer:* c, b, d, a. Step (c) can begin at the developer's connector or at the login page.

**Exercise 2.** List the work an app does when someone clicks the Claude sign-in button on its login page.

*Answer:* On each click, it sends the user to Claude, trades the returned code for an ID token, and finds or creates the user's account.

**Exercise 3.** A command-line tool starts a sign-in and asks the developer's back end every few seconds whether it has finished. Is this safe?

*Answer:* No. Someone else could sign in as that user. A CLI, desktop or mobile app waiting on the result must not get it from the back end.

**Exercise 4.** A translation service wants customers to cover their Claude usage. Does an approved sign-in achieve that?

*Answer:* It doesn't. Approval gives the app no ability to bill the user or to use Claude on their behalf. Linked billing, a separate feature, is what lets customers pay for Claude usage in a product.

**Exercise 5.** How can the feature bring in people who have never visited the developer's website?

*Answer:* They sign up from inside Claude when they add a connector that has a Verified listing.